The `managed-agents/self-hosted-sandboxes/openshell-policy` reference in Anthropic's claude-quickstarts repository runs the tools of Claude Managed Agents sessions in NVIDIA OpenShell sandboxes, and its ARCHITECTURE.md lists 18 open points. The first concerns memory stores and skills. The sandbox image has no writable `/mnt/memory`, and the base policy has no memory or skill routes. Agents that use memory stores or skills will therefore fail. The document says to add both, and to prove the routes, before using such agents.